The Corporate Development (Corp Dev) template of the S&P Global plugin's tear-sheet skill sets the tone of its document as "analytical and evaluative, not promotional." The document is a target evaluation profile for an internal Corp Dev team assessing a potential acquisition. The template explains the tone rule in one line: "This isn't a pitch — it's an assessment."